To have a Claude Agent SDK agent pick up rule files kept in a folder above its working directory, and not only the ones beside it, add `"project"` to `settingSources` in TypeScript or `setting_sources` in Python. That value reads `.claude/rules/*.md` in the working directory and in its parent directories. It also reads the project's root instructions file, for which two paths under the working directory are accepted: `CLAUDE.md` directly inside it, or `.claude/CLAUDE.md`. The working directory is the `cwd` option's value, falling back to the current directory of the process.